PandaDoc's Claude Marketplace listing illustrates its use with four sample requests. A user can ask Claude to prepare an NDA (non-disclosure agreement) from their existing templates, to send a proposal to a client, to check which contracts are still waiting to be signed, or to pull the complete audit trail for any document.